At month's end, the bookkeeper of a small law firm has a list of questions: which hours were recorded, which invoices went out, what sits in trust for a client, and whether that client wrote in about a bill. The managing partner also wants to know who has approached the firm as a possible new client.

With the 8am MyCase plugin, which connects Claude to 8am's legal practice management software MyCase, attorneys and staff can ask Claude to review time entries, invoices and trust balances, read client portal messages, and review leads. The bookkeeper signs in with her own MyCase account and asks each question in plain language; the requests run under her existing MyCase permissions. If her review shows that a payment needs recording or moving, she does that in MyCase, because payments can't be recorded or moved through Claude.